According to Anthropic's guide "The AI Investment Firm", firms using Claude need to establish governance. The guide lists three matters it should cover: who can publish skills (a team's methods written down for everyone to run), what data each workflow can reach, and who owns the results. It adds that this investment continues throughout the life of the program.